**Timelines: what Claude Sonnet 5.6 assumes**

Time estimates from Claude Sonnet 5.6 usually rest on one assumption when you give it a task: that the model does the work itself. A prompt that needs a timeline should therefore do two things. It should ask for the timeline explicitly, and it should say who will do the work, for example "two engineers on our team will implement this plan."